**Does "be maximally thorough" do any harm?**

*Back on an older Claude model I stuffed our prompt with reminders so it wouldn't cut corners. Surely extra caution can't hurt on a newer one?*

It can raise your bill. The most common kind of stale prompt text is overly specific instruction added to make up for an older model's weaknesses. Typical examples are "verify twice," "be maximally thorough," a mandatory step-by-step procedure, and a hand-rolled reasoning scratchpad.

A newer model generation obeys these literally. The result is additional tool rounds and longer writing, all billed, with accuracy no better. Anthropic measured this on a support-desk evaluation, where prompts written for Claude Opus 4.8 cost more per ticket on Claude Opus 5 at unchanged accuracy.